To check whether an existing monitoring vendor is named by Anthropic as a place to send Claude API and Anthropic SDK traces (OpenTelemetry records of requests), compare it with these names: Splunk, Snowflake, Sentry, Raindrop, Pydantic Logfire, PostHog, New Relic, Mixpanel, LangSmith, Langfuse, Honeycomb, Grafana Cloud, Elastic, Dynatrace, Datadog, Databricks, Braintrust, Arize AI, and Amazon CloudWatch Omni. These 19 make up the list of partner platforms. A vendor outside it remains usable if it accepts the OpenTelemetry Protocol (OTLP).